# Code review: a macOS profile that lets Claude Desktop users switch to Claude Enterprise

The change adds two keys so that users can alternate between a cloud provider and Claude Enterprise. It places them in a new profile, apart from the cloud provider keys:

```xml
<key>importThirdPartyHistoryIntoOrgUUID</key>
<string>{YOUR-ORGANIZATION-UUID}</string>
<key>forceLoginOrgUUID</key>
<string>{YOUR-ORGANIZATION-UUID}</string>
```

**Value format.** Drop the braces, and don't add quotation marks in a profile. The value is the **Organization ID** from **Organization settings > Organization and access**, in a custom settings payload for the preference domain `com.anthropic.claudefordesktop`:

```xml
<key>importThirdPartyHistoryIntoOrgUUID</key>
<string>YOUR-ORGANIZATION-UUID</string>
<key>forceLoginOrgUUID</key>
<string>YOUR-ORGANIZATION-UUID</string>
```

**Placement.** Update the configuration profile that already carries the Claude settings. For switching, the cloud provider keys and `deploymentOrganizationUuid` stay, and they must share a profile with `importThirdPartyHistoryIntoOrgUUID`. On Windows the place is one `HKEY_LOCAL_MACHINE` policy, not `HKEY_CURRENT_USER`, since Claude reads one policy location there. Linux (beta) uses the root-owned `/etc/claude-desktop/managed-settings.json`.

**Sign-in choice.** Please confirm that neither the profile nor the bootstrap server sets `disableDeploymentModeChooser`, and that `deploymentMode` is unset or `any`. With those conditions met, the welcome screen offers **Or sign in with Claude.ai**.

**`forceLoginOrgUUID`.** This key is optional. It makes the app block Claude accounts outside the organization, keeping users off other organizations and personal accounts, where nothing migrates. Because the provider keys remain, if users click **Sign in with Claude Console**, add the ID of each Claude Console organization you allow.

**For the rollout notes.** Cloud provider settings keep applying while a user works with the provider, and both modes share some folders on the computer.